Discovery research is a feature of Rampify, an SEO and AI search visibility plugin in the Claude marketplace. It uses six playbooks: category visibility, comparisons, scenarios, developer workflow, narrative and market opportunity. The playbooks shape the questions a buyer would ask, and those questions are written fresh in the user's conversation. Claude answers them, while Rampify records whether the user's business comes up and which sites get cited.